Trying out a new MCP server in Claude Managed Agents (beta) can be done on one session without touching the saved agent. The developer waits until that session is `idle`, since the change requires this state, and then overrides its server list or its tools locally. The fields are `agent.mcp_servers` and `agent.tools`, and the call is UpdateSession, `POST /v1/sessions/{session_id}`. If the trial works out and the saved configuration should change, that takes a separate request to a different endpoint: UpdateAgent, `POST /v1/agents/{agent_id}`.